Two choices shape how a Claude Managed Agents (beta) agent uses dynamic workflows, the feature for writing and running multi-agent programs: whether the feature is on, and which predefined agents a workflow run can use. The first is made with `workflows` in the agent's `multiagent` block. The second is made with the `predefined_agents` list of `workflows`. In Java and PHP that list is spelled `predefinedAgents`. In C# and Go it is `PredefinedAgents`, the setting is `Workflows`, and the block is `Multiagent`.